Whenever Claude declines a request, Hana's writing app catches the refusal and runs her own backup logic, a tangle of conditionals that she wrote in an afternoon and no longer trusts. The app uses the Anthropic TypeScript SDK.

Fallbacks are the SDK feature for this case. Version 0.103.0, released on 2026-06-09, added support for server-side fallbacks on refusal, in which the fallback is handled on the server. Not every API provider supports server-side fallbacks, so the same release added a client-side fallbacks middleware for providers that lack them. Hana's choice depends on her provider: server-side fallbacks where they are supported, the client-side middleware where they are not.

Version 0.115.0 (2026-07-24) extended both paths. It expanded the client-side fallback credit token types and added a server-side fallbacks default option.